**Q: I keep saying yes to my own feature ideas. How do I decide what actually gets added to the MVP?**

Write a scope definition before building begins. Anthropic's "The Founder's Playbook: Building an AI-Native Startup" names this as the antidote to scope creep, the sprawl of a product beyond its original boundaries. The document describes three things: what the product does, what it deliberately does not do, and the specific evidence from real users that would justify adding something new. Having it in writing moves the decision point. Rather than asking "should we build this?", the guide has you ask whether a critical mass of users have told you they can't get value from the product without the addition.